**Claude Code transcript files (`.jsonl`)**

A Claude Code transcript file records a session with one JSON object per line. An object can be a message, a tool use or tool result, a record of a request Claude Code sent to the model, or a metadata entry. This entry format is internal and changes between versions, so a script that parses the file directly can break on any release. Build on `/export` or on the script interfaces instead: `claude -p` with `--output-format json` or `stream-json`, `claude -p --resume`, hooks, or the Agent SDK.